Three views make Promptfoo evaluation results readable in the Claude Cookbook summarization guide of August 7, 2024. The spread of numeric scores appears in a seaborn box plot, and figures such as count, mean, minimum and maximum come from the pandas method `describe()`. A grouped bar chart compares how often each model and prompt combination passed, a value the Python notebook calls the pass rate and calculates as `(df[col] == "PASS").mean()`.

```python
score_cols = [col for col in df.columns if col.endswith("_score")]
score_data = df[score_cols].melt()
sns.boxplot(x="variable", y="value", data=score_data)
summary_stats = df[score_cols].describe()
```